**Counting the models behind a single reply**

*My Claude API request to `claude-opus-5` came back as one response, so one model handled it, right? We have server-side fallback on.*

Not necessarily. Server-side fallback, a beta feature set through the `fallbacks` field, lets the API retry a refused request on another model and still return a single response. The record of what happened is `usage.iterations`, which lists each model that ran, in the order it ran. Read it from first to last to reconstruct the attempts.

When the final response is still a refusal, check `usage.iterations` alongside `stop_details`. A `fallback_message` entry there means that a fallback model ran and declined as well, and the fix is to rephrase the request.